Per-message effort needs adjusting when a combination of latency changes moves between configurations in a measured latency search on the Claude API. A configuration is one choice of model, effort level and thinking setting, and a combination is a set of changes switched on together. Every combination runs on every configuration carried forward. For each of those runs, per-message effort is reset to the levels that the particular configuration accepts.